Each time a technical writer named Oskar closes and relaunches his practice agent, it has forgotten everything from the previous run. He keeps a text file of earlier details and retypes them at the start of every session.

Stage 3 of the guided demo in the Agent SDK Workshop (anthropics/agent-sdk-workshop) addresses this. It is the last of the demo's four stages, numbered 0 to 3, in which one agent repeats one task and gains a capability each time. Oskar flips the `ENABLE_MEMORY` switch in `config.py` and runs `./workshop demo` again. The toggle uses `hooks` from the Claude Agent SDK for Python together with a persistence tool, a tool for storing information so that it lasts. The result is an agent that remembers across restarts. When he wants a clean slate again, `./workshop reset` clears all memory files.